**Q: I've got a spreadsheet of employee data saved on my laptop. Can I use the Excel skill in the Paycor WISE Assistant plugin from anywhere I use Claude, or is it tied to one place?**

It is tied to one place. The skill is `send-excel-data-to-wise`, and the Paycor WISE Assistant listing in the Claude plugin marketplace marks it as "ONLY for Claude for Excel". Claude for Excel is the Claude add-in that runs inside Microsoft Excel, and the listing describes that setting as having the workbook open and no file access.

In that setting, the skill is used when the user wants to send data from the open workbook to WISE, Paycor's AI-powered assistant. It is not meant for use outside the Excel add-in.